Business-pulse is the skill in Anthropic's small-business plugin that writes a one-page snapshot, the pulse, from an owner's connected tools. For composing it, the skill directs Claude to use the exact template in `reference/output_template.md`. Only sections backed by real data go in, and headers for connectors that were unavailable are left out. Depth follows the request: a casual "how are we doing" gets a fuller report, while "quick snapshot before a call" gets a tighter one.